**If only some tools are loaded at the start, is the strict mode grammar built from just those, then rebuilt each time another one appears?**

Not on Claude 5.5 and earlier models. On those models, `defer_loading` (the Claude API option that keeps a tool out of the system-prompt prefix until tool search discovers it) acts independently of grammar construction for strict mode. The grammar is built from your full list of tools, deferred or not.

Since the grammar covers every tool from the beginning, a tool that loads dynamically mid-conversation doesn't change it, and grammar caching is preserved. The prompt cache holds as well, for its own reason: the discovered definition is appended to the conversation history as a `tool_reference` block, which leaves the prefix untouched.